**Q: Am I right that TRY's decision had as much to do with working with Anthropic as with the model itself? I remember something about support.**

You remember correctly that the vendor relationship counted. According to Anthropic's case study on TRY, the Norwegian advertising and marketing group that adopted Claude Enterprise, what distinguished Claude from competitors was Anthropic's collaborative approach to implementation and ongoing support. The case study says this offered strategic partnership potential that aligned with TRY's entrepreneurial culture and its focus on quality over quantity. It lists this alongside product factors such as output quality, security and adaptability, without assigning weights to them.